# Three Ways the Healthcare Plugin Uses Its Document Extractor

In Anthropic's anthropics/healthcare repository, home of the Claude for Healthcare plugin, the doc-extract skill provides shared document-to-text extraction. Components reach that logic by three different routes.

| Route | Who uses it | What it involves |
|---|---|---|
| Invoking the script | Other skills, such as fhir | They call `scripts/extract.ts` directly. |
| Importing functions | The contracts skill | It imports doc-extract's functions and keeps its ingest caching on the contracts side. |
| A bundled copy | The contracts MCP server | It ships `servers/documents/src/extract.mjs` so its bundle stays self-contained. |

Importing is the route for code that is already written in bun TypeScript, since it avoids shelling out:

```ts
import { extract, resolveLit } from "../doc-extract/scripts/extract";
const lit = resolveLit([myRoot]); // also checks myRoot/node_modules/.bin/lit
const text = extract(lit, "/path/to/file.pdf"); // string | null
```

The `lit` bin comes from liteparse, and `resolveLit([myRoot])` also looks for it at `myRoot/node_modules/.bin/lit`. The `extract` function returns either a string or `null`.

The contracts skill's caching arrangement matches how doc-extract is built. The extractor is a single stateless script that reads a file, prints JSON to stdout and writes nothing to disk. It describes itself as PHI-safe because it has no caches and no temp files, and it leaves caching to its callers.

The third route carries a maintenance cost. Because the MCP server holds its own copy, fixes must be ported to both `servers/documents/src/extract.mjs` and the skill's `scripts/extract.ts`.